`renew-cert` is the setup component command that renews the server certificate in a Docker Compose deployment of Claude Platform MCP tunnels (research preview) with programmatic access:

```bash
docker compose run --rm setup renew-cert --output=dir:/data
```

Arguments after the service name take the place of the `setup` service's `command`, which holds the `init` arguments, while its `entrypoint` is preserved. Inside the container, the full invocation is `/setup renew-cert --output=dir:/data`.